A freelancer is helping a client debug a cocktail-menu assistant on Claude Fable 5.1. The client emails over saved conversations, and the freelancer replays them under the freelancer's own organization. A mismatch is signalled, but without the detail seen on the freelancer's own test chats.

The limit is tied to who created the blocks. The `anthropic-thinking-prefix-mismatch` response header sometimes accompanies a report that a replayed `thinking` block no longer matches its conversation. It gives the kind of edit, its pattern and the changed path only for blocks created by your own organization. For all other blocks it carries just the bare fact of the mismatch.

To find the edit, run `prefix_diff.py`, which compares consecutive requests and needs only what the app sent. The header is unpublished and may change or stop without notice, so use it when present but never depend on it.